**Null dimensions in per-user cost rows**

A null model, tier, region or speed in the legacy Claude Enterprise Get Per-User Cost report often means the dimension was not requested in `group_by[]`. After grouping, code execution can still lack a model and a context-window tier, some flat fees lack a model, and rows with an unset region (those matched by `inference_geos[]=not_available`) lack a region. Populated values look like `claude-opus-5-5`, `0-200k` or `200k-1M`, `global` or `us`, and `fast` or `standard`. In `/v1/organizations/analytics/user_cost_report` they sit in `model`, `context_window`, `inference_geo` and `speed` respectively.